**`thinking_tokens`: one of three comparison points**

`thinking_tokens`, found in a Claude API response at `usage.output_tokens_details.thinking_tokens`, is among the values to review when trying adaptive thinking in place of extended thinking. The other two are answer quality and latency. Run a sample of real requests with the new settings, then set all three against the results recorded earlier under `budget_tokens`. The comparison belongs before any traffic is moved to the adaptive configuration.